A freelance developer has built a helper for Claude Code that is supposed to step in and review her work, but it shows up only some of the time. She wants written advice on how to word the part that tells Claude Code when to call it.

Anthropic's `anthropics/claude-plugins-official` GitHub repository has a file for this. It is `triggering-examples.md`, titled "Agent Triggering: Best Practices", and it sits at `plugins/plugin-dev/skills/agent-development/references/triggering-examples.md`. The plugin-dev plugin is a toolkit for developing Claude Code plugins, and agent-development is one of its seven skills. The file is a guide to writing trigger descriptions, the text that says when an agent should be used, so that the agent is dispatched reliably. It covers where that text belongs, its format, which trigger types to include, how many scenarios to write, and ready-made templates.